Ben administers the internal tools at an engineering firm and has just deployed a new Model Context Protocol (MCP) server. As a quick smoke test, he wants to ask it which prompts it offers. His first draft left out the parameters altogether, on the assumption that such a question needs none.

The method is `prompts/list`, which requests the prompts and prompt templates a server has, and in MCP specification version 2026-07-28 its `params` object is required. A complete request looks like this:

```json
{
  "jsonrpc": "2.0",
  "id": "list-prompts-example",
  "method": "prompts/list",
  "params": {
    "_meta": {
      "io.modelcontextprotocol/protocolVersion": "2026-07-28",
      "io.modelcontextprotocol/clientInfo": {
        "name": "ExampleClient",
        "version": "1.0.0"
      },
      "io.modelcontextprotocol/clientCapabilities": {}
    }
  }
}
```

In this request `params` holds only `_meta`, which states the protocol version `2026-07-28`, identifies the client as `ExampleClient` version `1.0.0`, and gives an empty client capabilities object.